**Q: What does the start of the MCP auth flow look like when the client ID is a URL?**

In the Client ID Metadata Document flow from SEP-991, the Model Context Protocol (MCP) proposal created 2025-07-07, the MCP client sends an authorization request whose `client_id` is the URL where it hosts its metadata:

```
client_id=https://app.example.com/oauth/metadata.json
redirect_uri=http://localhost:3000/callback
```

The authorization server authenticates the user, detects that the `client_id` is URL-formatted, and fetches it:

```
GET https://app.example.com/oauth/metadata.json
```

The response is a JSON document with fields such as `client_id`, `client_name` and `redirect_uris`, which the server goes on to validate. SEP-991 is kept as a historical record of the accepted design, so use the current MCP specification for authoritative requirements.